Before it can download the week's delivery rota, a catering company's agent meets a sign-in screen and stops, so a staff member types the password by hand each Monday.

With the computer use tool on the Claude API, where Claude Opus 5.5 operates a desktop through screenshots, mouse and keyboard, the username and password can go in the prompt, wrapped in XML tags such as `<robot_credentials>`:

```text
Sign in to the rota program and export this week's deliveries.
<robot_credentials>
username: rota-bot
password: example-password
</robot_credentials>
```

This comes with a warning. Running computer use inside applications that require a login raises the risk of bad outcomes from prompt injection. The developer should read Anthropic's guidance, "Mitigate jailbreaks and prompt injections," before handing any credentials to the model.